The system prompt, the project context, every prior message, every prior tool result and the newest message are all read again whenever a user sends something in Claude Code. This repetition happens because nothing carries over inside the model between calls: a message in Claude Code is a fresh API request, and the request itself must supply everything the model needs to know about the session.